The commerce-evals skill, in the commerce-builder Claude Code plugin from anthropics/commerce-agents, directs graders at the final tool arguments and the state those arguments produced. Concretely, that means the ids on the last presentation call, the fields on the staged change, and the cart and memory store after the turn. The wording of the agent's reply is graded only for strings that must appear or must not appear.